# Which request do I send? Compliance Settings on the Claude API or on AWS

An organization switches its Compliance API on or off by posting a `state` to `/v1/organizations/compliance_settings`, the Update Compliance Settings endpoint. The path and body are the same in the two requests below. The host and the authentication depend on the platform.

## If you call the Claude API at `api.anthropic.com`

Send your API key as a bearer token. The `anthropic-version` header is optional.

```bash
curl https://api.anthropic.com/v1/organizations/compliance_settings \
    -H 'Content-Type: application/json' \
    -H 'anthropic-version: 2026-10-21' \
    -H "Authorization: Bearer $ANTHROPIC_API_KEY" \
    -d '{"state": {"type": "enabled"}}'
```

## If you use Claude Platform on AWS

Use the regional host and sign the request with SigV4 using AWS credentials. This version adds a session token header and a workspace ID header.

```bash
curl https://aws-external-anthropic.$AWS_REGION.api.aws/v1/organizations/compliance_settings \
    -H 'Content-Type: application/json' \
    -H 'anthropic-version: 2026-10-21' \
    --aws-sigv4 "aws:amz:$AWS_REGION:aws-external-anthropic" \
    --user "$AWS_ACCESS_KEY_ID:$AWS_SECRET_ACCESS_KEY" \
    -H "x-amz-security-token: $AWS_SESSION_TOKEN" \
    -H "anthropic-workspace-id: $ANTHROPIC_AWS_WORKSPACE_ID" \
    -d '{"state": {"type": "enabled"}}'
```

## Side by side

| | Claude API | Claude Platform on AWS |
|---|---|---|
| Host | `api.anthropic.com` | `aws-external-anthropic.$AWS_REGION.api.aws` |
| Authentication | `Authorization: Bearer` header | `--aws-sigv4` with `--user`, plus `x-amz-security-token` |
| Workspace header in the request | Not included | `anthropic-workspace-id` |

## Errors to plan for

Both commands enable the Compliance API. When a call to this endpoint fails, the value of `error.details.error_code` can be `sandbox_egress_restricted`, sent with HTTP 403, or `compliance_api_in_use`, sent with HTTP 400. Handle the Claude API's general HTTP errors as well, since any method can return them.